# Decision Guide: Matching a Task to a Craft.io Capability in Claude

The Claude marketplace listing for Craft.io, a product management platform, names five capabilities of its integration with Claude. The task at hand indicates which one applies.

**If the job is adding, changing or ranking work items,** the capability is backlog management. It creates, updates and prioritizes work items across all of a user's workspaces, and it covers statuses, priorities, sprints, labels and custom fields.

**When a document has to define what will be built,** look to specs. This capability drafts PRDs (product requirements documents) and breaks them into user stories, working with awareness of the user's feedback, OKRs (objectives and key results) and existing work items.

**For making sense of customer input,** feedback triage is the match. It submits, updates and analyzes customer feedback so as to surface feature requests, cluster themes and tie insights directly to work items.

**Where day-to-day work must line up with larger goals,** use strategy. It manages portfolios, initiatives, objectives and key results to align tactical work with high-level strategy.

**If the question is about roadmaps, capacity or dependencies,** execution planning applies. It builds data-driven roadmaps, plans sprints against team capacity and maps the dependencies between items.

Sprints appear under two headings, which can cause confusion. In backlog management, the sprint is listed alongside statuses and labels among the things covered when work items are created, updated and prioritized. In execution planning, the sprint is the thing being planned, measured against the capacity of the team.